**A promising edit that must not be made**

Failing transcripts from a Claude app's eval suggest that rewriting one prompt paragraph would lift the score, but the user declared that paragraph off-limits before round one. It stays as written, whatever the likely gain. Edits go instead to what the user opened up: perhaps tool descriptions, a skill or instruction file, the rest of the system prompt, agent loop or harness code, the model, or parameters such as `effort`, `thinking` and `max_tokens`. The `/claude-api hillclimb` workflow settles this before iterating by agreeing on a scope, which may be as broad as "whatever moves the target".